# What an eval tells you about an Agent Skill

An Agent Skill that handled one trial prompt well has shown very little. Its author still does not know whether it holds up when users phrase requests differently, whether it copes with edge cases, or whether the agent would have done just as well with no skill at all. Structured evaluations, called evals, answer those three questions. They also supply a feedback loop, so the skill can be improved systematically through eval-driven iteration.

The unit of an eval is the test case, which has three parts. The **prompt** is a realistic user message, the kind of thing a person would actually type. The **expected output** is a human-readable description of what success looks like. **Input files** are optional and hold whatever the skill needs to work on. For a skill named `csv-analyzer`, the prompt might ask for the top 3 months by revenue as a bar chart, the expected output might read "A bar chart image showing the top 3 months by revenue, with labeled axes and values," and the input file would be the sales CSV.

Every test case is run twice. One run uses the skill, and the other runs without it or with a previous version of it. The second run is the baseline, and comparing the two shows what the skill contributes.

Specific pass/fail checks are left out at the start. These checks are called assertions, and they are added after the author has seen what the first run produces. A first draft of a test set therefore needs prompts and expected outputs, along with any input files the tasks require.